**Who retries? Comparing the Messages API and the Message Batches API under CMEK**

A team running a nightly summarization job on Claude Platform can send its work through the Messages API or the Message Batches API. If the workspace uses a customer-managed encryption key (CMEK), the choice determines who handles an unreachable key.

The key sits in the customer's key management service (KMS), so a KMS outage can cut Anthropic off from it. Failure may not be immediate: requests that store data under the key might go on succeeding for up to 1 hour. Past that point they fail until Anthropic reaches the key again.

**Through the Messages API.** A request that fails this way returns a 503 error with the code `cmek_key_unreachable`. The job can retry it.

**Through the Message Batches API.** The platform does the retrying. It keeps trying those requests until one of two things happens: the key becomes available, or the batch expires. An outage that outlasts the batch therefore ends the retries, and the job should account for that case.

**A different failure to keep apart.** A key that someone has disabled is a separate case from one that can't be reached. While the key is disabled, Messages API requests in the workspace return a 400 error with the code `cmek_key_disabled`. The remedy is re-enabling the key in the KMS. Requests that failed while the key was disabled aren't retried once it is re-enabled, so the job needs its own list of what failed in order to send that work again.